**Flash cards: non-promptable offerings on Claude Platform**

Claude Platform classifies a developer's product as promptable or non-promptable by what its end customers can do. These cards cover typical non-promptable products and the reason attached to each.

**Front:** Name the four reasons given for typical non-promptable offerings.
**Back:** Fixed output, limited instructions, limited output, and limited instructions and output.

**Front:** A shopper browses a catalog. What do they see, and what is the reason?
**Back:** Descriptions written from the developer's product data. Fixed output.

**Front:** A user submits a transaction for expense categorization. What returns?
**Back:** A category taken from the developer's list. This is also fixed output.

**Front:** Which product carries the reason "limited instructions and output"?
**Back:** The fraud check. The customer makes a purchase, and the result is "Approved" or "declined".

**Front:** What do the last three products share?
**Back:** The customer performs an action (browsing, submitting, purchasing) instead of describing a request.

**Front:** Which product carries the reason "limited instructions", and on what condition?
**Back:** The meeting recap, in which people hold a meeting and get a summary of it. It is non-promptable if only the developer writes the instructions and end customers can't add to or change them.

**Front:** List the three limited-output products.
**Back:** Retail shopping assistant, travel search, and airline support assistant.

**Front:** Passengers ask the airline support assistant questions in their own words. What keeps it non-promptable?
**Back:** Answers come only from flight data, policies, and the passenger's bookings. Each one is checked against those sources before display, and other requests are declined.